A relay process that passes each streaming event along and never looks at the finished reply has no use for an accumulated message. If that process also needs to keep memory use down, the Anthropic Python SDK offers a leaner way to stream from the Claude API: add `stream=True` to `client.messages.create(...)` and iterate the raw events directly. The developer gives up final-message accumulation by choosing it, because the SDK does not build the complete message for this form of the call.

```python
events = client.messages.create(
    model="claude-opus-5-6",
    max_tokens=64000,
    messages=[{"role": "user", "content": "Write a fable"}],
    stream=True,
)
for event in events:
    print(event.type)
```